An elevator-maintenance company tuned its prompts against Claude Sonnet 4.6, which logs inspections by clicking through a desktop scheduling program. Now finance wants the workload billed through AWS, and the developer must pick among AWS's options without changing models.

This workflow relies on the computer use tool, which is in beta for five models: Claude Opus 4.7, Claude Opus 4.6, Claude Opus 4.5, Claude Sonnet 4.6 and Claude Haiku 4.5. All five appear on the Claude API, Claude Models on Google Cloud (Anthropic managed and Google managed), Microsoft Foundry (hosted on Anthropic), Amazon Bedrock (bedrock-runtime) and Claude Platform on AWS. Amazon Bedrock, a separate listing from bedrock-runtime, has only Claude Opus 4.7 and Claude Haiku 4.5 in beta.

So the company can choose Amazon Bedrock (bedrock-runtime) or Claude Platform on AWS, and Claude Sonnet 4.6 needs the `computer-use-2025-11-24` beta value on either.